Developers who want to check the licensing terms before building on one of Anthropic's Claude API starter projects will find the details in a file named `LICENSE` in the repository. The license that applies is the MIT License. The README of anthropics/claude-quickstarts, the Claude Quickstarts repository, puts it this way: "This project is licensed under the MIT License".